Compliance review cases, notices and items became supported in the Anthropic CLI (`ant`) on 2026-11-24. The same day brought data controls managed by Google, which applied to user profiles and to Google Cloud projects. These API additions were released together in version 2.14.0 of the CLI.